**Anthropic's Qualified Billing Business Registration Number**

Anthropic's Qualified Billing Business Registration Number in Japan is T7700150134388. Anthropic has completed registration as a qualified invoice issuing business, which allows corporate customers to claim input tax credits for Japanese consumption tax (JCT). Customers can check the number on the "Qualified Invoice Issuer Publication Site" of the National Tax Agency.